During a code review, Mei notices that a colleague's role-change script sends a dated version line with its request, while her own draft of the same call leaves it out. She maintains the team's automation and wants to know whether her draft is missing something mandatory.

Both scripts call the Claude API's Update Workspace Member endpoint, the beta organization endpoint that changes a User's role in a Workspace. This endpoint accepts `anthropic-version` as a string header and marks it optional, so Mei's draft omits nothing required on that point. If she chooses to send it, Anthropic's reference example uses the value `2026-10-21`, written in curl like this:

```bash
-H 'anthropic-version: 2026-10-21'
```

That flag sits alongside the example's `Content-Type` and `Authorization` headers on the POST to `/v1/organizations/workspaces/{workspace_id}/members/{user_id}`.